**Ports and shared code for the commerce-agents verticals**

Ports 8000-8003, 3000-3003 and 3100-3103 are the ranges used by the four vertical examples in anthropics/commerce-agents. Code that those verticals' APIs and web apps have in common is placed in `examples/demo_common/` and `examples/web-shared/`. A single vertical, with its `api/`, `data/`, `storefront-web/` and `merchant-web/` subfolders, occupies a folder of the form `examples/<vertical>/`. The parent directory `examples/` acts as the repository's npm workspace.